The "We Are / We Are Not" table in the guideline template of Tribe AI's Brand Voice plugin for Claude Cowork pairs each brand voice attribute with a counterpart to avoid. The template calls it "The foundational brand identity anchor". According to the template's usage notes, the table should have a minimum of 4 rows and ideally 5 to 7. A row takes this form:

```
| We Are | We Are Not |
|---|---|
| **[Attribute 1]** — [brief description] | **[Counter 1]** — [what to avoid] |
```